Extension Maintainers are the people who approve changes to a Model Context Protocol (MCP) extension, and their approvals do not require review by the Core Maintainers. There is one exception. A stage change, meaning a move between the lifecycle stages of Experimental, Beta and Stable, is approved by a Core Maintainer. What the Extension Maintainers may change still depends on the stage that the extension has reached.